Out of forty Claude projects at an insurance brokerage, the claims manager cares about two. The developer's nightly job currently pulls figures for everything and throws most rows away.

With the Usage and Cost Analytics API, the `claude_project_ids[]` filter returns only the projects that a request names. It belongs to the beta for reports by project and project tag (beta header `analytics-usage-cost-2026-08-24`), and both the usage and cost endpoints take it. Each ID gets its own entry:

```text
claude_project_ids[]=claude_proj_...&claude_project_ids[]=claude_proj_...
```

To get the IDs, the developer can run a report with `group_by[]=claude_project_id` and copy the `claude_project_id` from the rows for the two claims projects.

Upgraded projects need extra care. If either claims project is an upgraded project, the request needs an entry for each of that project's IDs.